The volunteer who drafts an astronomy club's monthly sky guide wants to call Claude on Amazon Bedrock from a terminal and is unsure which login the command will pick up. The latest version of Anthropic's `ant` CLI sends the request to Bedrock's `bedrock-runtime` endpoint once a region is given, through either the `ANTHROPIC_BEDROCK_REGION` variable or the `--bedrock-region` flag. Signing uses credentials from the default AWS credential chain, except when `AWS_BEARER_TOKEN_BEDROCK` is set.

A region does not always win. Several settings outrank it and can route the request somewhere other than Bedrock, so the volunteer should leave all of them unset:

- `ANTHROPIC_API_KEY` and `ANTHROPIC_AUTH_TOKEN`
- an `ant` profile chosen with `--profile` or `ANTHROPIC_PROFILE`
- Workload Identity Federation variables
- settings for other cloud platforms